**Quoted a minute ago, unreachable now**

Diego writes a customer newsletter. In Slack, Claude quoted and cited an industry article for him. When he pasted the same link and asked for a full read-through, Claude reported that it couldn't open the page. To Diego this looked like a contradiction.

Claude Tag treats searching and opening a page as different actions. A search returns content from the pages it matches, and Claude reads and cites that content, so it can answer from a page that search surfaced. Opening a URL is a fetch from the sandbox, the isolated environment built for the thread, and the host has to be allowed. That holds whether a user pasted the URL or a search returned it.

Diego can work from what the search returned, or ask an admin to allow the article's host so that Claude can open the link itself.